**My root-cause-capa run in Claude for Manufacturing said "The Quality Register was not updated" and showed me a page in the chat. I'm thinking my 8D is still fine. Is it?**

If the cause was that the `Artifact` or `ArtifactData` tools were unavailable, you are right. The skill says that the investigation and the 8D corrective action report are unaffected in that situation. What changes is the Quality page, the Quality Register of open corrective actions. It is offered in the conversation instead, it shows only the current NCR (nonconformance report), and it comes with the message "The Quality Register was not updated".